**lbo-model on interest and circular references**

The lbo-model skill in the model-builder agent plugin of Anthropic's anthropics/financial-services GitHub repository warns that interest calculations in a leveraged buyout (LBO) model can create circularity if they reference balances affected by cash flows. It describes the chain as Interest → Cash Flow → Paydown → Ending Balance. When interest is computed from the ending balance, the chain circles back to its start. The skill's fix is to calculate interest on the Beginning Balance, not on the average or ending balance.